CREparser Lease Abstraction runs what its Claude marketplace listing calls consent sweeps. A consent sweep works across a portfolio of leases and identifies which of them need the landlord's consent for an asset sale, a merger or a change of control. The connector gives the result together with the clauses that decide the question for those leases.